**Q:** Resume is refused on our Linux SSH host. The newest `[SSH] Whether conversations on <host> may be resumed here:` line in Claude Desktop's `main.log` ended in `not_json` today and `silence` yesterday. What's failing?

**A:** Those come from two groups of results, both for Linux and macOS hosts. `silence` and `timed_out` mean that the host or its launcher was too slow to answer. `not_json`, `run_failed` and `too_much` concern this command:

```bash
claude auth status --json
```

Any of those three means the command either exited with an error or printed something other than its answer. So yesterday was a slow response, and today points to how that command ran or what it output.